A tester at a kitchenware shop compares the shopping agent's replies with sentences he wrote in advance. Runs keep failing over phrasing even when the right pan ends up in the cart.

The `commerce-evals` skill, part of the commerce-builder Claude Code plugin in anthropics/commerce-agents, points the grading elsewhere. It grades the final tool arguments and the state they produced: the ids on the last presentation call, the fields on the staged change, and the cart and the memory store after the turn. The reply's wording is graded only for strings that must or must not appear.

In a case's `expected` object, his test becomes:

```json
"expected": {
  "cart_contains": ["..."],
  "reply_omits": ["..."]
}
```

`cart_contains` lists real ids from his fixtures. `reply_omits` lists forbidden strings, and `reply_includes` is available for required ones.